Claude Code's VS Code extension changed how it opens a Claude Code on the web session in version 2.1.323. When the folder has Claude Code's sandbox turned on, the extension no longer switches to the session's branch on the user's behalf, and the dialog explains why. The condition is that the sandbox is on in the folder where the web session is being opened.